**Trying a plugin command from several directories**

Checking how a Claude Code plugin command behaves across working directories takes two quick runs, such as `cd /tmp && claude /command-name` and `cd /other/project && claude /command-name`, where `/command-name` stands for the slash command under test. A more basic test has the plugin installed and consists of `cd /path/to/plugin` followed by `claude /command-name args`. Both checks come from the "Testing Plugin Commands" tips in the examples of plugin-dev's command-development skill, in Anthropic's anthropics/claude-plugins-official repository.